Anthropic's webinar "Claude Code in Financial Services: From Analyzing Data to Modernizing Legacy Systems" has a portion devoted to legacy code modernization. That part of the on-demand session covers practical approaches to two kinds of work: COBOL-to-cloud migrations, meaning moving legacy COBOL systems to the cloud, and mainframe modernization.